Customer data accessed by an Anthropic employee can sometimes be traced to a workspace or a user profile. In the Claude API's compliance feed, `GET /v1/compliance/activities`, an `anthropic_access` record carries a value like "wrkspc_01HX..." in `workspace_id`, unless the data has no workspace attribution, in which case the field is not set. A value like "uprof_01HX..." appears in `user_profile_id` solely for data created under a user profile. Code that reads the workspace as a UUID from `workspace_uuid` relies on a deprecated field, and `workspace_id` is the replacement.